**Q: I've built plenty of comps tables by hand. What does Anthropic's initiating-coverage skill expect the Comparable Companies discussion to argue?**

Five things, according to the Task 5 (Report Assembly) reference in the equity-research plugin of anthropics/financial-services. First comes the peer selection rationale, meaning why these 5-10 companies were chosen. A statistical summary follows, with the max, 75th percentile, median, 25th percentile and min. Claude then explains the choice of multiple: why EV/EBITDA versus EV/Revenue versus P/E. It justifies any premium or discount that the target company deserves, and it closes with a comparable companies value per share.